The brand-voice-enforcement skill in Tribe AI's Brand Voice plugin for Claude Cowork reads its enforcement settings from `.claude/brand-voice.local.md`. It reads this file even when the brand guidelines themselves came from somewhere else, such as the current session. Two settings are listed: `strictness`, which takes the values strict, balanced or flexible, and `always-explain`, which sets whether brand choices are always explained. With `always-explain` set to true, the skill has Claude include brand application notes with every response.